**Which kinds of Salesflare records can I look up through the Claude connector, and can it add anything new?**

With the Salesflare connector for Claude you can look up accounts, contacts, opportunities, tasks, notes, meetings and customer interactions stored in the Salesflare CRM. It also goes beyond lookups, since it can be used to create or update CRM records. A rep could ask Claude to pull up the meetings and notes tied to a customer, then have it create a record or update an existing one. Both reading and writing follow the permissions of the connected Salesflare user.